`raw.parse()` turns a raw Claude API response into a `Message` object in the Anthropic Python SDK. Here `raw` is the result of `client.messages.with_raw_response.create(...)`, the form of the call that exposes headers and other response metadata. What `parse()` returns is the `Message` that `messages.create()` would have returned.

```python
raw = client.messages.with_raw_response.create(
    model="claude-opus-5-6",
    max_tokens=1024,
    messages=[{"role": "user", "content": "Hello"}],
)
message = raw.parse()
```